Creating a matter in the employment-legal plugin of Anthropic's claude-for-legal repository does not make it the active one. Claude's instruction is to leave the active matter alone and ask: "Want to switch to `<slug>` now? (`/employment-legal:matter-workspace switch <slug>`)". By then the matter's folder holds a `matter.md` built from a template, a `history.md` containing one "Opened" entry, and a blank `notes.md`. These steps follow the intake interview in the matter-workspace skill's `new <slug>` subcommand.